**Q: We run computer use through Amazon Bedrock, where I heard the old `computer_20251124` tool still works. Safe to keep it for Claude Sonnet 5.6?**

Not safe. That Bedrock exception belongs to Claude Fable 5.2, where `computer_20251124` returns a 400 on every platform except Amazon Bedrock. Claude Sonnet 5.6 and Claude Opus 5.6 have no `computer_20251124` tool at all, Bedrock included.

While you audit the integration, check for two more features missing on both models. Neither Claude Opus 5.6 nor Claude Sonnet 5.6 offers 300K batch output, and neither has fast mode unless the docs list it for that model. Any job that depends on one of these three needs reworking before the switch.